**Q: Which data standard does the FHIR Developer skill for Claude Code actually target? And which version?**

It targets HL7 FHIR R4. The FHIR Developer agent skill gives Claude Code specialized knowledge of that standard, which is used for healthcare data exchange. If your integration or API is built on FHIR R4, the skill's knowledge matches the version you are working with. That knowledge spans resource structures, cardinality rules (required versus optional fields), the LOINC, SNOMED CT and RxNorm coding systems, RESTful API patterns, and patterns for implementing validation.